More than three conditions at once is what half of one health app's users are managing, according to a customer case study published by Anthropic. The app in question is Juno, whose Claude-powered voice and text agents talk with people living with chronic illness about how they feel each day. Juno had grown past 100,000 users when the figure was reported.